**Q: I've got `themes` at the top level of my Claude Code `plugin.json`, and `claude plugin validate` warns about it. Did I break something?**

Nothing is broken. A top-level `themes` key still loads, as does a top-level `monitors` key, but each draws a validator warning. Their place in the manifest is the `experimental` object, which contains `themes`, `monitors` and `evals`. The manifest shape of those three may still change.

`experimental.themes` takes a path or array of paths to theme files or directories. Setting it replaces the default `themes/` scan instead of adding to it, so include every location you want loaded.

```json
{
  "name": "deploy-tools",
  "experimental": {
    "themes": "./themes/"
  }
}
```